**I run a small shop and heard Anthropic did some kind of tour for small businesses. Was that a one-time thing, or did anything come after it?**

More came after it. Anthropic announced the next leg of its Claude SMB tour, and that leg includes free partner webinars and community-run workshops. In the same announcement, titled "Claude for Small Business launches new workflows, integrations, and training programs," Anthropic said it was releasing new Claude for Small Business workflows and integrations to help owners run and grow their business. Separately, Lina Ochman, Head of U.S. SMB at Anthropic, shared what she learned during the Claude SMB Tour and what is next for the program in a piece called "What 1,000 small business owners taught us about AI."